**Q: Our outbound traffic goes through a proxy that requires credentials, and we also want webhooks for our agents. What's the oldest Anthropic Java SDK version that covers both?**

Version 2.30.0, released on 2026-05-06, added both. On the client side, the Anthropic Java SDK gained support for proxy authentication. On the API side, the release added support for Claude Managed Agents multiagents and outcomes, webhooks and vault validation. More webhook events came afterward: agent and deployment webhook events were added in version 2.47.0 on 2026-06-30, so pick that version or a later one if those are the events you plan to handle.